# Enforced checks versus risk reducers: two layers of defense for async tools

With async tools on the Claude Messages API, a slow call is first answered with `status: "running"`, and Claude continues with other work until the late result arrives. Defenses against prompt injection in such an application fall into two layers, and they give different guarantees.

| | Checks in your code | Output-handling practices |
| --- | --- | --- |
| Role | Main safeguard for a deploy, refund, payment or similar step | Supporting measure |
| What you do | Refuse the call until your records show that the approval or check passed; take the step's values from your records | Treat tool output as untrusted, label third-party text with its origin, escape its angle brackets |
| Can tool output defeat it? | It can't get past the check | The risk is lower but still present |

The first layer is needed because Claude doesn't pause during a running call. It can request the risky tool before the approval exists, so its interpretation of a tool result must never be the thing that holds the step back.

Two rules make the first layer sound. The approval record is written by the approver or the checking system itself, never from something Claude sends or from text that a tool relays. The step's sensitive values also come from you: the tool accepts an ID and looks up the payee, address or URL, or compares the value with a list that you maintain. A value copied directly from Claude's call is not used.

The second layer covers what remains. Injected text can't invent an approval or add a payee to your list, but it can still steer which approved step Claude runs, which listed value it picks, and at what moment.